A kiosk vendor wants Claude to check its lobby displays by looking and clicking, nothing more. The developer dreads writing stub methods for every other mouse and keyboard action just to block them.

Stubs aren't needed. The computer toolset in the Claude Python and TypeScript SDKs (beta) has 17 tools, and a driver is a subclass of `BetaAbstractComputerToolset20260801` with one method for each tool it supports. Whatever the subclass leaves unimplemented goes to the API marked as disabled. If she writes only `screenshot` and `left_click`, the other 15 tools are sent as disabled.

The default also works in the other direction. Each tool she does implement is on without further setup. Should she later add a method that she doesn't want active in some deployment, she turns that tool off through the constructor's `configs` option.